**Identifying the parent of a nested subagent (Python Agent SDK)**

When a message comes from a subagent nested under another subagent, the Python Agent SDK can report which subagent is the parent. The parent's agent id is stored on the `SessionMessage` as `parent_agent_id`, available starting with version 0.2.140 of the Python Agent SDK. Three kinds of message carry `None` there: those from the main session, those from a top-level subagent, and those in older sessions. A non-`None` value marks a nested subagent's message.

```python
from claude_agent_sdk import get_session_messages

messages = get_session_messages("550e8400-e29b-41d4-a716-446655440000")
nested = [m for m in messages if m.parent_agent_id is not None]
```